# `prefer1m` and `modelPrefer1mContext` in the model picker

`prefer1m` and `modelPrefer1mContext` change how a model is listed in the model picker of Claude Desktop on third-party (3P) with an LLM gateway. With either one set, a model whose `name` matches the model ID used by the picker appears as a single entry. That entry carries no **1M context window** label, so the absence of the label isn't evidence of a failed match in this case.